# Briefing: Scheduling and Keeping Reconciliations

**Subject:** Best practices in the reconciliation skill of Anthropic's finance plugin (knowledge-work-plugins repository on GitHub)

**Overview.** The skill guides account reconciliation, in which general ledger balances are compared to subledgers, bank statements or third-party data. It names eight best practices: timeliness, completeness, documentation, segregation, follow-through, root cause analysis, standardization and retention. This briefing covers the four that govern when reconciliations are done, which accounts they cover, what form they take and how they are kept.

**When they are due.** Timeliness means finishing within the deadline on the close calendar. According to the skill, that deadline is typically T+3 to T+5, meaning three to five business days after period end.

**Which accounts are covered.** Completeness applies to all balance sheet accounts, each reconciled on a defined frequency. Material accounts are reconciled monthly and immaterial accounts quarterly, so a less significant account is done less often but is not left out.

**What form they take.** Standardization asks for consistent templates and procedures across all accounts.

**How long they are kept.** Retention covers both the reconciliations and their supporting detail. The best practice names no number of years and instead points to the organization's own document retention policy.

**Caution.** The skill assists with reconciliation workflows and does not provide financial advice. Qualified financial professionals should review every reconciliation before sign-off.